`data_residency` is the object in a Claude API Update Workspace request (`POST /v1/organizations/workspaces/{workspace_id}`) that holds the workspace's data residency configuration. Inside it, `allowed_inference_geos` names the permitted inference geo values. It takes either an array of specific geos, chosen from `"global"` and `"us"`, or the string `"unrestricted"`, which allows all geos.

```json
{
  "data_residency": {
    "allowed_inference_geos": ["us"],
    "default_inference_geo": "us"
  }
}
```